**Q: Will my screen reader repeat the whole input line every time I hit a key in Claude Code? And how do I hear what I've typed so far?**

In Claude Code's screen reader mode, the opt-in plain-text interface started with `claude --ax-screen-reader`, typing at the end of the input line makes Claude Code write only the characters that change. The same holds when you press `Backspace` at the end of the line. Your screen reader therefore echoes just those characters. To review the prompt, use your screen reader's read-current-line command. Claude Code keeps the terminal cursor on the input caret, the point where you're editing, so that command reads the prompt you're working on.